**Checking an MCP server's state and tools**

An MCP server in a TypeScript Agent SDK session is in one of five states: `"pending"`, `"connected"`, `"needs-auth"`, `"failed"` or `"disabled"`. That state comes in `status`, next to the server's `name`. Optional extras are `serverInfo` (with `name` and `version`), `error`, `config`, `scope`, `source` and `tools`. A tool entry always has `name`, and can include `description`, `_meta`, and `annotations` with the booleans `readOnly`, `destructive` and `openWorld`. The type holding all of this is `McpServerStatus`.

```typescript
function destructiveTools(server: McpServerStatus): string[] {
  return (server.tools ?? [])
    .filter((t) => t.annotations?.destructive)
    .map((t) => t.name);
}
```